**A dashboard that is both too high and too low**

Kenji's internal dashboard shows Claude costs that look a hundred times too large per row, yet some cost codes are missing entirely. He fetches the data once from `GET /v1/organizations/analytics/cost`.

Two properties of the Analytics API cost report on Claude Enterprise (beta) explain it. Amounts are in cents and can include fractions of a cent, so his code should convert them and keep the decimals. They already include the organization's discount, so he shouldn't subtract it again, and they may not match the invoice.

Each call also returns up to 1000 rows. When `has_more` is true, more rows remain, and he has to keep paging until it isn't. Stopping after the first page leaves the totals short.